A bill can cover output tokens that never appeared in a non-streaming Claude API response. This happens when a model starts writing, declines midway, and another model then answers the request. The interrupted try is charged, omitted output included, and the try that delivered the answer is charged too. Both rules belong to server-side fallback, the beta feature that moves a refused request to another model.